A role-playing game generates side quests through the Claude API. For each call, the server builds a fresh schema that lists the items in that player's inventory as the allowed values. Quests arrive well formed, but every request starts with a pause.

The game is using structured outputs, the feature that enforces an output shape from a schema. A new or changed schema pays a one-time wait while it compiles. A schema generated per request is new whenever the inventory differs, so that wait keeps coming back.

Keep the schema and the tool set stable, and don't generate schemas per request. One quest schema can serve every player, with the inventory passed in the message text. A compiled schema stays cached only for a while after its last use, so a schema for a rarely requested quest type can pay the compile wait again after a quiet spell.